Oleksandr builds an internal inventory page and wants to know which details he can read about his organization's Anthropic notification endpoint, how its dates are written, and what appears when nobody gave it a label.

The `anthropic_beta_organization_webhook` data source in the Anthropic Terraform provider (public beta) describes a webhook endpoint that belongs to the organization rather than to a workspace. It exposes nine read-only attributes: `created_at`, `description`, `disabled_reason`, `enabled_events`, `id`, `name`, `state`, `updated_at` and `url`. The two timestamps, `created_at` for when the endpoint was created and `updated_at` for when it was last changed, are in RFC 3339 format. `name` is a short label and `description` holds notes about the endpoint. Each is an empty string when none was given, so Oleksandr's page should test for an empty string to spot an unlabeled endpoint.